**OAuth 2.0 credential types in Claude Tag**

**OAuth 2.0 JWT bearer** and **OAuth 2.0 client credentials** are two credential types offered in the Claude Tag custom connector form. OAuth 2.0 JWT bearer is for APIs that accept a JWT signed with your private key in exchange for an access token; DocuSign is an example. OAuth 2.0 client credentials is for machine-to-machine OAuth with a client ID and secret.